**My agent overthinks simple tickets. Can I cap its reasoning tokens?**

*On the Messages API I'd shrink `budget_tokens`. What's the equivalent in Claude Managed Agents?*

Use effort, set on the agent's model. Extended thinking, the feature behind `budget_tokens`, is not available as a developer setting in Managed Agents. You can set a thinking budget only on the Messages API.

Effort is the control for depth and cost on models with adaptive thinking, which is the mode Managed Agents uses on models newer than Claude 4.5. If the agent runs a Claude 4.5 model, Managed Agents switches on manual thinking with a fixed budget of its own, and you can't shrink it.

One correction about your old approach: `budget_tokens` was never a cap. It is a target, and only `max_tokens` is a hard limit on a Messages API request.